`auto_raise` is a read-only field of the `SpendLimit` object in the Claude platform's organization API. It holds the automatic raise on the spend limit, in the form of a `SpendLimitAutoRaise` object, or `null` if the limit has none.

```
auto_raise: SpendLimitAutoRaise or null
```

Only one kind of limit can have an automatic raise: the per-user limit of a Claude Enterprise member.